**Comparison: the base client and a platform client in the Claude SDKs**

The anthropics/anthropic-sdk-typescript repository ships `@anthropic-ai/sdk`, the official TypeScript SDK for the Claude API, and separate platform clients in `packages/{aws,bedrock,foundry,google-cloud,vertex}-sdk`. Its README and its CLAUDE.md contributor file show how the two kinds of client differ in handling a request.

The README's base client reads a first-party key and passes the model as a request parameter:

```js
const client = new Anthropic({
  apiKey: process.env['ANTHROPIC_API_KEY'], // This is the default and can be omitted
});

const message = await client.messages.create({
  max_tokens: 1024,
  messages: [{ role: 'user', content: 'Hello, Claude' }],
  model: 'claude-opus-5-6',
});
```

**Credentials.** `ANTHROPIC_API_KEY` is the base client's default key. A platform client must never send it to the platform's host, and the same ban covers the other first-party credentials, `ANTHROPIC_AUTH_TOKEN` and a profile.

**Model.** Protocol translation for a platform can put `model` into the URL.

**Betas and version.** As a header, `anthropic-beta` holds a comma-joined list. It is one of only two list headers that CLAUDE.md names; the other is `x-stainless-helper`, also comma-joined, which contributors merge through the existing helper. Translation for a platform can instead carry `anthropic_beta` and `anthropic_version` in the request body.

**How the change is classified.** Moving these values around is, in the wording of CLAUDE.md, "mapping, not rewriting the request."